**BM25 (Best Match 25)**

BM25 stands for Best Match 25. It is a popular algorithm for lexical search in retrieval-augmented generation (RAG) pipelines, where lexical search means classic text search for exact term matching. Anthropic's Claude with Google Cloud's Vertex AI course introduces BM25 as the lexical half of a pipeline that also includes meaning-based semantic search.